**Which prompt does this batch result answer? (Rust)**

A batch holding "Summarize Hamlet" first and "Summarize Macbeth" second may deliver the Macbeth summary first, because the Claude Message Batches API makes no promise about result order. Position therefore cannot identify a result. What does is the ID chosen at build time: if the Macbeth entry's `BatchCreateRequest` was given `"request-2"`, the Anthropic Rust SDK shows that value in the `custom_id` field of its result line.

```rust
let mut results = batches.results(&batch.id).await?;
while let Some(line) = results.try_next().await? {
    println!("result for {}", line.custom_id);
}
```